A 50–70% reduction in chip validation cycle time is one of the headline results in claude.com's customer story about UST. The digital transformation company reached that figure with Claude Code, running Opus 4.8, at work on its hardware validation platform. UST does not treat the figure as final: its stated aim is a validation pipeline that runs faster still.